Petra's game studio keeps its agent instructions in the same repository as the code. She would prefer not to upload them separately each time they change, and she is also considering mounting a stranger's project.

When a Claude Managed Agents session mounts a repository as a `github_repository` resource, skills are discovered automatically, with no upload and no `skills[]` entry. They must sit at exactly this path in the repo root:

```
.claude/skills/<name>/SKILL.md
```

Three conditions apply. Discovery works in cloud sandboxes only. It needs the `read` tool, which is on by default. The scan happens once, at session start, from the checked-out branch or commit, so a skill added afterward is not discovered by that session.

The stranger's project calls for caution: repository skills are agent instructions, so only trusted repositories should be mounted.